The Meta-Framework (Skill 9) of the scientific-problem-selection skill, in the bio-research plugin of Anthropic's knowledge-work-plugins repository, ends with eight core documents in an organized folder, one for each of Skills 1-8:

1. `01_Problem_Ideation.pdf` (2 pages)
2. `02_Risk_Assessment.pdf` (2 pages)
3. `03_Impact_Assessment.pdf` (2 pages)
4. `04_Parameter_Strategy.pdf` (2 pages)
5. `05_Decision_Tree.pdf` (1-2 pages)
6. `06_Adversity_Playbook.pdf` (2-3 pages)
7. `07_Problem_Inversion.pdf` (1-2 pages)
8. `08_Integrated_Plan.pdf` (4-6 pages)

The complete deliverable package comes to about 20-25 pages of documentation plus supporting materials.